Comparing platforms for geographic control of Claude inference turns up one difference in API coverage. All three of the Claude API, Claude Platform on AWS and Claude Models on Google Cloud (Anthropic managed) list data residency for the Messages API on their supported models. Only the first two also list it for agents, where the geography is set by an `inference_geo` pin. The Anthropic-managed Google Cloud platform has no data residency entry for that product, Claude Managed Agents.